**Q: I figured I could start working through a vendor's setup guide for their remote MCP server and sort out login details whenever they come up. Any problem with that?**

The order on Claude Platform puts credentials earlier. Make sure you hold the necessary authentication credentials for the remote MCP server before you follow that server's connection instructions. Credentials are the second of three steps: they come after reviewing the server's documentation and before the company's server-specific instructions.

A remote MCP server is a service that a company deploys to provide remote access to services and tools through the MCP protocol, and Claude reaches it through the Anthropic MCP connector API. Connect only to a server you trust, once you have reviewed its security practices and terms.